**Allow "Always allow" for connector tools** is an organization setting for Claude Cowork on Team and Enterprise plans. It appears under **Permissions** in **Organization settings > Cowork** and controls whether members can skip per-task approval for write-capable connector tools. The setting is off by default, so members approve those tools for each task until the organization turns it on.